# How to start building a Claude Managed Agents agent with the onboarding command

The command `/claude-api managed-agents-onboard` begins a guided interview that carries an idea for an agent through to a live test session. Claude Managed Agents is Anthropic's hosted agent service, and a session is a single run of an agent on it.

**1. Start the interview.**

```
/claude-api managed-agents-onboard
```

**2. Describe the task.** The interview opens with one broad question: what should the agent do, and what kicks it off (a person, an event or a schedule)? Give a full answer, because nothing is configured until you finish.

**3. Configure the agent.** Your description is turned into a proposed agent config, the reusable, versioned definition that covers tools, skills, model and system prompt. You react to a concrete draft and get at most one batched follow-up for true gaps. If part of the design needs a credential, it is flagged here but not requested.

**4. Configure the environment.** This step defines the sandbox that the agent runs in.

**5. Run a session.** Credentials are collected once at this point. They bind in the `sessions.create()` call, and a smoke test exercises them.

Steps 2 through 5 are the four beats of the flow: describe, agent, environment, session. The Console quickstart moves through the same arc.

To begin from a ready-made template, add a quickstart name after the subcommand:

```
/claude-api managed-agents-onboard deep-researcher
```

If you skip the name and one of the templates fits the job you describe, the interview offers it once before continuing.